**Q: I changed my password on a website that Claude signs in to for me. How do I give Claude the new one? Will that alter anything on the site?**

Open Settings > Capabilities > Saved logins, select the login, and select "Update password." This changes only the copy saved in Claude. The password on the website stays as it is, so the option can't be used to reset a site password. Updating also restarts the expiry period, and the saved password then expires 90 days from that update. Saved logins let Claude sign in for you when it uses its browser. They are in beta and rolling out gradually on Pro, Max, and Ultra plans in the US.